**The `read:claude_code_managed_settings` scope**

`read:claude_code_managed_settings` is the scope that an API key needs in order to call Get Claude Code Managed Settings Configuration, the Claude API endpoint at `GET /v1/organizations/claude_code/managed_settings/configuration`. The accepted credential is an organization-level Admin API key that carries this scope. With it, the caller can read the organization's Claude Code managed settings mode and RBAC Group order. The Claude Code Managed Settings API is in beta and is offered to Claude Enterprise organizations only.